An operations manager at a furniture retailer, Dana, keeps the list of add-ons that the marketing team uses with Claude. A colleague has asked for an advertising reporting add-on, and Dana has three blanks to fill in: who makes it, whether anyone has checked who that maker is, and how it is classified.

The Claude marketplace listing for Hermoso Ads Reporting answers each one. The plugin is made by Hermoso AI. Its developer tier is Verified, and the listing explains the label: "Verified plugins come from developers whose identity Anthropic has verified." What was verified, in that wording, is the developer's identity, so Dana records it that way. For the last blank she copies the plugin's three categories, which are Marketing, APIs and Websites.